# What happens to bad requests sent to the mcpdo daemon

An mcpdo command with the wrong credential does not swap a running daemon for a new one. It fails loudly, and the live daemon stays in place. Oversized input is turned away as well: a request line above 1 MiB gets rejected. Omitting the credential offers no way in either, because MCP Inspector v2 gives its `mcpdod` daemon no path for unauthenticated requests. The credential, checked with a constant-time comparison and required each time, is the daemon's bearer token.